For marketing and advertising analytics that can be read from Claude without altering the accounts behind them, the Claude marketplace lists a read-only plugin that works through an Analytics MCP server hosted by Adspirer. MCP stands for Model Context Protocol. According to the listing, the user's accounts are never changed by it. Adspirer is the maker, and the plugin is called Adspirer Marketing Analytics.